**Q: I keep seeing ElevenLabs mentioned next to Claude. What does ElevenLabs actually provide?**

According to the ElevenLabs cookbook in Anthropic's claude-cookbooks GitHub repository, ElevenLabs provides AI-powered speech-to-text and text-to-speech APIs for creating natural-sounding voice applications. Speech-to-text turns spoken audio into a transcript, and text-to-speech turns written text into spoken audio. The cookbook names two of its advanced features: voice cloning and streaming synthesis. In the cookbook's voice assistant, ElevenLabs supplies the speech processing and Claude supplies the responses. The company's site is elevenlabs.io.